**True or false: five claims about programmatic tool calling**

Test each claim about programmatic tool calling, the Claude Platform feature that lets Claude run code in a code execution container and call your tools from it. "All four platforms" means the Claude API, Claude Platform on AWS, Claude Models on Google Cloud (Anthropic managed), and Microsoft Foundry (hosted on Anthropic).

**1. "It can be switched on inside Managed Agents."**
False. Managed Agents does not offer programmatic tool calling. The Messages API does.

**2. "Only version 5 and later models support it."**
False. Claude Opus 4.5, Opus 4.6, Opus 4.7, Opus 4.8 and Claude Sonnet 4.6 are the supported 4.x models, and they are supported on all four platforms.

**3. "A Haiku model can use it."**
True for one model. Claude Haiku 5.5 is listed on all four platforms, and no other Haiku model appears on any list. Claude Haiku 4.5 lacks the feature even though it accepts `code_execution_20260120`, the minimum required version of the code execution tool, and later versions.

**4. "It qualifies for zero data retention, because intermediate tool results stay out of Claude's context window."**
False. Claude's code can filter tool outputs so that only the final output enters the context, but that is a separate matter from retention. The feature is built on code execution containers, whose data is retained for up to 30 days, so it is not eligible for zero data retention (ZDR). This status covers calls to `/v1/messages` with the `code_execution` tool.

**5. "Its HIPAA status matches its ZDR status."**
True. For `/v1/messages` with the `code_execution` tool, programmatic tool calling is not HIPAA eligible either.